The review-issue command in anthropics/claude-cookbooks has Claude present its review of a GitHub issue in six parts: Issue Summary, Classification, Validity Check, Suggested Response, Suggested Labels and Suggested Action. Claude then calls the AskUserQuestion tool to ask three things: whether to post the drafted response, whether to add the suggested labels, and whether to close the issue, if closing is appropriate. Action is taken only on the basis of what the user approves.